A visit-by-visit schematic and a schedule of assessments have their own places in the NIH/FDA protocol template: 1.2 Schema for the first and 1.3 Schedule of Activities for the second. The opening summary of the trial stays at a few sentences that describe the protocol and briefly state its hypothesis. That short entry is the Study Description field of the Synopsis, in the template included with Anthropic's clinical-trial-protocol skill.